**Incompatibilities of JSON outputs**

JSON outputs, enabled on the Claude API with `output_config.format`, have two incompatible features. The first is citations: enabling them returns a 400 error, since citation blocks must be interleaved with text and strict JSON schema constraints conflict with that. The second is message prefilling, so Claude's response can't be prefilled in such a request. Web search is a partial case. The request goes through, but no citations appear in the resulting JSON.